**Browser use runs through the Messages API**

The browser use tool (`browser_toolset_20260801`) is used by declaring it in a Messages API request. Claude Managed Agents does not offer it. Support is limited to select models, and each platform has its own list: Claude Opus 5.6, for instance, supports the tool on the Claude API but is absent from the Amazon Bedrock list, while Amazon Bedrock (bedrock-runtime) includes it.